Vishaal Gupta, President of Enterprise Learning and Skills at Pearson, was quoted in Anthropic's July 23, 2026 announcement of its expanded Claude Certification Program. He said: "Anthropic has built the first proctored certification among AI labs that uses the same trusted infrastructure for skills, credentials, and verified outcomes that Pearson uses across professional licensure." A proctored exam is one taken under supervision.